`clear_at` is a field on a `role: "system"` message in the Messages API, and it accepts exactly two values: `"never"` and `"next_user_message"`. The default is `"never"`. Under that value the message renders, meaning the model receives its text, at its position on every request that includes it. The other value limits the message to the current turn. Turn scoping is in beta and needs the header `mid-conversation-system-clear-at-2026-08-21`.